**Where a saved note ends up**

An agent in Claude Managed Agents tries to save `/mnt/memory/notes.md` and fails, because that parent directory is read-only. Saving inside `/mnt/memory/demo-memory/`, the directory of an attached `read_write` memory store (beta), persists the note to the store, and sessions sharing the store stay in sync. On a self-hosted sandbox the note first lands in a local copy, and neither the store nor other sessions have it until the worker syncs. These file reads and writes are done with the standard agent toolset, whereas on Amazon Bedrock the agent uses memory tools that the service runs.